**Amazon Bedrock, not bedrock-runtime. No-thinking support for Claude Sonnet 4.6?**

Claude Sonnet 4.6 isn't on that list. On Amazon Bedrock, as distinct from Amazon Bedrock (bedrock-runtime), the Messages API turns off thinking on Claude Opus 4.8, Claude Opus 4.7, Claude Sonnet 5 and Claude Haiku 4.5.

It also does so on three models at `high` effort or lower only: Claude Opus 5 and Claude Haiku 5.5 with `thinking.type` set to `disabled`, and Claude Sonnet 5.5 with `between_tools`.

Claude Sonnet 4.6, Opus 4.6 and Opus 4.5 appear on the longer list for Amazon Bedrock (bedrock-runtime).